Once an API key is saved as a network secret on a Claude Code cloud environment, its value can't be displayed again, and giving it different hosts means deleting the secret and re-creating it. Each secret is entered individually. Saving happens when you select **Add** on the form, so the dialog's **Save changes** button plays no part. To reach that form, edit the environment at claude.ai/code, open the **Network secrets** row of the **Edit cloud environment** dialog, and choose **Add secret**.